**Walkthrough: a home visit with Binti's Claude-powered tools**

Binti is a technology company that serves child welfare agencies, and it has built Claude, Anthropic's AI model, into its platform. Co-founder and CEO Felicia Curcuru described the routine that the tools address: hours of interviewing a family in person, then 6-8 hours in the office writing notes and an assessment, with 50% or more of a worker's time going to administrative work. With Binti's features, a visit can proceed as follows.

1. **Capture the meeting.** The social worker records the family meeting or takes handwritten notes.
2. **Upload the material.** Binti Form and Case Note Completion accepts either one. A recording can be uploaded immediately after the visit, even from the worker's car.
3. **Review the drafts.** On returning to the office, the worker finds AI-drafted documentation already prepared and ready for review. According to Curcuru, the AI in Binti's product accurately captures what families say and places it in the right form fields.
4. **Look up case details.** When a question arises, the worker asks Chat with Binti AI in natural language instead of searching hundreds of pages of documents. Each answer cites its sources, and feedback mechanisms support continuous improvement.
5. **Leave the judgment to people.** Curcuru said that the AI "never makes judgments about whether a family is suitable". Its role is to give social workers more accessible information and less administrative burden, not to make decisions on their behalf.